**Q: A coworker told me that the only cancel tool on the Check server for Claude is for payments, and that there's nothing about authorizing partners. Is he right?**

He is mistaken on both points. Besides `cancel_payment`, the Claude marketplace listing for Check includes `cancel_implementation`. It also shows two partner authorization tools, `authorize_employee_partner` and `authorize_integration_partner`. Check is a US payroll infrastructure platform, and these tools are part of the server that connects Claude to the Check Payroll API. The listing gives their names without describing their inputs, and it says that the server has over 270 tools in all.